**Q: I'd like to kick off a Claude Code task from my terminal before my commute and follow it up on my phone. I thought `claude --teleport` was the flag for that?**

Teleport goes the other way. `claude --teleport` pulls a task that you started on the web or in the Claude mobile app into your terminal, and it requires a claude.ai subscription. For starting a task locally and continuing it on mobile, the best option in Claude Code takes two steps. First, run this command:

```bash
claude --cloud
```

Then open the Claude mobile app and continue the task there. The pairing to remember for the terminal-to-phone direction is `claude --cloud` followed by the Claude mobile app.